**Q: What's the recommended retry sequence when a fallback credit token gets rejected? Order matters to me, I'm writing the loop now.**

Fallback credit is a Claude Platform beta (header `fallback-credit-2026-07-01`) that bills a retry of a refusal on another model at cache read prices when the refusal's token is sent. Prepare up to three attempts and move to the next one only after a 400 error:

1. Continue the refused partial response, sending the token.
2. Resend the original request, still with the token.
3. Resend the original request without a token.

The first two attempts keep the credit in play, while the third gives it up and bills normally. Omit the first when `fallback_has_prefill_claim` is `false`, and omit the third when server tools have already run.